**I assumed Claude's Gmail connector could only look at one email at a time. Is that right?**

No, that is mistaken. The Gmail connector from the Claude marketplace lets Claude read entire email threads, meaning the full chain of messages in a conversation, and use them to give you context. Claude can also search through your messages. According to the marketplace listing, these two abilities help you find important emails quickly, understand long conversations and stay on top of your inbox. For a discussion that ran across many replies, Claude can read the whole exchange instead of a lone message from it.